An e-bike rental company keeps its billing service and its kiosk software as packages in one GitHub repository. Billing guidance for the agent lives in `packages/billing/.claude/skills/`, and kiosk guidance lives in a top-level `skills/` folder. The agent sometimes follows the billing guidance and does not know about the kiosk guidance.

Neither location is discoverable by the skill scan in Claude Managed Agents. For a repository mounted with the `github_repository` resource (cloud sandboxes only), the scan at session start covers the root `.claude/skills` directory. A `.claude/skills` inside a package subdirectory is outside the scan, although its skills can still surface when the agent reads files under that subtree, which accounts for the occasional billing behavior. A `skills/` directory outside `.claude` is not discoverable.

Moving both to root paths shaped like `.claude/skills/<skill-name>/SKILL.md` and starting a new session gets them discovered.